When should an MCP authorization server retrieve the JSON file behind a URL-formatted client ID? The recommended moment is after user authentication, and not before. Two more habits go with that timing: keeping outbound metadata requests under a rate limit, and recording failed fetches in logs so that they can be monitored. All three recommendations belong to the best practices for OAuth Client ID Metadata Documents in SEP-991, the Model Context Protocol proposal that was created on 2025-07-07.